Pass `review_expiry_days` each time you apply the Terraform file for customer-owned Amazon S3 storage under Enterprise Frontier Safeguards (EFS, in beta). The value sets the days after which Safety Case files and your team's responses expire, up to 9,999. Any apply that omits it returns the setting to its default of 2,555 days. Because a new number also governs files already in the bucket, dropping back from a higher number can expire older files and remove earlier versions.